**Q: My manager asked me to set up our first admin key in the Claude Console, and I've never done it. What will I see, and what should I have ready?**

Have the admin role in the organization and your secrets manager open. If the key must read the Compliance API's Activity Feed, enable that API first. Then:

1. Sign in to the Claude Console and open the Admin keys page, `platform.claude.com/keys/admin-keys`.
2. Click **Create admin key**, name it, select a key expiration, and click **Add**.
3. Copy the secret, which starts with `sk-ant-admin01-`, into your secrets manager. It's shown in full only once.

A key created while the Safety Cases API is available to your organization can also read and respond to Safety Cases, and you can't omit that access.